# Decision Guide: Styling Text with the `brand-guidelines` Skill

The `brand-guidelines` skill is an example of custom instructions for Claude, published in Anthropic's article "How to create Skills: Key steps, limitations, and examples" on November 19, 2025. The questions below follow its rules for text and backgrounds.

**Does the skill apply?** Its description calls for it when brand colors or style guidelines, visual formatting, or company design standards apply. It brings Anthropic's official brand colors and typography to any artifact that may benefit from Anthropic's look-and-feel.

**Is the text a heading or body text?**
- Headings, which the skill defines as 24pt and larger, are set in Poppins.
- Body text is set in Lora.

**Are those fonts on the system?**
- If so, the skill uses the installed Poppins and Lora.
- If not, it falls back automatically to Arial for headings and Georgia for body text. Installing fonts is not required, although pre-installing Poppins and Lora gives the best results.

**What is behind the text?** The skill selects text color according to the background, and it preserves text hierarchy and formatting.
- Primary text takes Dark, `#141413`.
- Text on a dark background takes Light, `#faf9f5`.

**Which main color fits a background or a secondary element?**
- A dark background uses `#141413`, and a light background uses `#faf9f5`.
- A subtle background uses Light Gray, `#e8e6dc`.
- A secondary element uses Mid Gray, `#b0aea5`.

**How is the chosen color applied?** The skill works with RGB color values for precise brand matching and applies them through the `RGBColor` class of python-pptx.